**Dollar view and percentage view in Claude's budget scenario chart**

The side-by-side budget scenario chart that Claude draws in chat has a toggle at the top with two views. The dollar view displays amounts and shows what gets smaller in each scenario. The percentage view displays each category's share and shows whether the balance of the organization shifts or whether everything just shrinks proportionally. Both views cover the same stacked bar charts.